**The `environment key is within 30 days of expiry` warning**

`environment key is within 30 days of expiry` is the opening text of a warning that the self-hosted Claude Managed Agents server writes to its log. It appears during the last 30 days of an environment key's 365-day validity, and it is logged on each request that uses the key. In a Kubernetes install, the servers run in the namespace `cma-server`. The warning means that the key needs to be renewed or replaced before it expires.